Reconciling token spend for a car-maintenance chatbot on Claude Fable 5.1, an analyst subtracts every thinking block that the logs list as "affected". The totals come out too low.

Those logs hold `input_transformations` entries, which the Claude API returns when the `thinking-binding-controls-2026-08-01` beta header is sent. Under preserved thinking, replayed `thinking` blocks are checked against the conversation that produced them, and the two entry types describe different outcomes.

A `thinking_dropped` block was removed from what the model received. It is not billed, whichever `reason` the entry gives. A `thinking_mismatch_allowed` block failed the prefix check on a request that got no error, which is possible on Claude Fable 5.1 with `prefix_mismatch_behavior` unset. It reached the model unchanged and was billed.

The analyst's sheet should therefore exclude only the `thinking_dropped` blocks and count the others as paid input.